When a dental group opens a new office, its IT contractor attaches the office's number to the appointment-reminder texting campaign in Zoom Phone, and when an office closes he takes the number off. He wants a script to do both. According to the granular scopes reference in the Zoom plugin for Claude, a file in anthropics/knowledge-work-plugins that maps Zoom API endpoints to OAuth scopes, adding and removing are separate actions on the same resource, `sms_campaign_number`.

"Assign a phone number to SMS campaign" uses `phone:write:sms_campaign_number:admin` or `phone:write:sms_campaign_number:master`. "Unassign a phone number" from an SMS campaign uses `phone:delete:sms_campaign_number:admin` or `phone:delete:sms_campaign_number:master`. Because his script makes both calls, it needs a write scope for the assignment and a delete scope for the removal.